The final-answer format that a prompt specifies works as a cost lever on the Claude Platform. Anthropic ran one 20-issue triage job on Claude Sonnet 5 under three formats in August 2026, with prompt caching on and three runs each at list prices. A one-line answer cost about $0.49 per run, a two-line answer about $0.57, and a memo with six headed sections 2.8 times the one-line cost. The `max_tokens` cap was 700 for the two short formats and 3,000 for the memo, and no response reached it.